Getting from an MCP-served skill's main file to its root directory takes one edit: drop `/SKILL.md` from the end of the URI and leave no slash behind. For the `git-workflow` skill, the main file is `skill://git-workflow/SKILL.md` and the root is `skill://git-workflow`, not `skill://git-workflow/`. Since every Agent Skill must have a `SKILL.md` at its root, that file's URI is always the root URI plus `/SKILL.md`. Both address forms are defined by the MCP Skills Extension, SEP-2640 (created 2026-04-23).